**Will retrying fix `scan_invalid_archive`?**

*A plugin version I uploaded with the Claude Plugins API has `content_scan.status` of `errored` and `reason` of `scan_invalid_archive`. I usually just retry errors. Also, does this mean something in my text was flagged?*

Retrying won't help, and nothing in the text was flagged. This `reason` means the content scan refused the version's archive or could not process it, so it never checked what the files say. Running the scan again does not change that. Fix the archive by changing the files, then store a new version. Causes include very repetitive content, and two file paths that differ only in letter case, Unicode normalization, or trailing dots and spaces, such as `Read.md` and `read.md`. For such a pair, rename one file.